**Superdesign in the Claude marketplace: a briefing**

Superdesign is a plugin listed in the Claude marketplace. Its listing describes it as a way to design or redesign frontend UI (the user interface that people see and interact with), presentations, and marketing graphics. The work takes place on the Superdesign infinite canvas.

The word "redesign" sits alongside "design" in that description, so the plugin is presented as covering both new pieces and reworked versions of existing ones. Three kinds of output are named: interfaces, slide presentations and graphics for marketing.

The listing also names what the plugin works with. It says Superdesign "Uses approved slide outlines, project context, and branchable drafts you refine." Each of the three items plays a different part. Approved slide outlines relate to presentations. Project context is information about the project the design belongs to. Branchable drafts are versions of a design that can be branched, and the listing assigns the refining of those drafts to the user.

Under the heading of what is included, the listing shows a skill called `superdesign`. By its own description, this skill designs or redesigns frontend UI, presentations and graphics on the Superdesign canvas, and it offers a choice of leading AI models. The description says the skill is to be used whenever the user wants to design something such as a page, a feature, a flow or a slide deck.